Model-derived gold, meaning eval reference answers taken from a model's outputs, does the most damage in a model migration. Gold derived from the incumbent, the model currently in use, makes that incumbent look best by construction. The successor gets penalised for every stylistic difference. The rule is firm: never use model A's outputs as gold when the question is A vs B.